**Deleting a Message Batch on Claude Platform on AWS**

*We use Claude Platform on AWS. I assume I can delete a batch with the usual api.anthropic.com URL and a bearer key?*

The AWS request has a different shape. It targets a regional `aws-external-anthropic` host, is signed with AWS SigV4 using your AWS credentials, and sends a workspace header:

```bash
curl https://aws-external-anthropic.$AWS_REGION.api.aws/v1/messages/batches/$MESSAGE_BATCH_ID \
    -X DELETE \
    -H 'anthropic-version: 2026-10-21' \
    --aws-sigv4 "aws:amz:$AWS_REGION:aws-external-anthropic" \
    --user "$AWS_ACCESS_KEY_ID:$AWS_SECRET_ACCESS_KEY" \
    -H "x-amz-security-token: $AWS_SESSION_TOKEN" \
    -H "anthropic-workspace-id: $ANTHROPIC_AWS_WORKSPACE_ID"
```

Your region appears in both the hostname and the `--aws-sigv4` value. The access key pair goes in `--user`, the session token in `x-amz-security-token`, and the workspace ID in `anthropic-workspace-id`. Only batches that have finished processing can be deleted, so cancel an in-progress one first.